**Converting the Claude button CSS to design tokens. How do I read pixel values out of the `em` expressions?**

Read the number before `em`. Each scalable size in the Claude button CSS has the form `calc(Nem / 14)`, where N is the size in pixels when the text is 14 pixels:

```css
.claude-button {
  min-height: calc(40em / 14);
  padding: calc(8em / 14) calc(12em / 14);
  gap: calc(10em / 14);
  border-radius: calc(8em / 14);
}
.claude-button svg {
  width: calc(20em / 14);
  height: calc(20em / 14);
}
```

That gives 40 pixels of height, 8 and 12 pixels of padding, a 10-pixel gap, an 8-pixel radius and a 20-pixel logo. Resize by changing only the `font-size` line, not these expressions. The button serves sign-in and Linked billing in Claude Platform OAuth, a prerelease Beta Service that can change and might not suit production.